An agent in a dog-training app suggested an advanced drill to a ten-week-old puppy's owner. The developer has two questions: what reasoning led there, and exactly what data the app's backend received along the way.

The Claude Console session viewer for Claude Managed Agents (beta) answers each with a different view. The **transcript** suits the first question. It groups the conversation by model request, including thinking, tool calls with their inputs and results, and message text as it streams. You can filter the events and copy or download them as JSON.

The second question belongs to the **Events** tab of the Inspector side panel. It lists every raw event on the current thread in the order the server sent it, and selecting an event shows its JSON. Developers and Admins can open either view from `platform.claude.com/sessions`.